**A teammate's Claude Code prints "its network source differs from the one declared for it in settings" when adding a marketplace. Mine words it differently. Are these separate problems?**

It is one error with two wordings. Before Claude Code v2.1.287, the message read:

```text
Cannot add marketplace "<name>": its network source differs from the one declared for it in settings (kind, target, or a fetch-shaping field such as headers / ref / path / sparsePaths)
```

From v2.1.287, it reads:

```text
Cannot add marketplace "<name>": its source doesn't match its extraKnownMarketplaces entry in user or managed settings
```

Both mean the source given for the marketplace, a catalog of plugins, differs from the one its `extraKnownMarketplaces` settings entry declares, so Claude Code refuses the add.